You installed Anthropic's Rust SDK (beta) to send messages to Claude, and the project now has to work with the Admin API too. No second library is needed, because the `anthropic` crate provides the Admin API as an opt-in Cargo feature. Its name is short, just `admin`, and you pass it to `cargo add` after the `--features` flag:

```bash
cargo add anthropic --features admin
```